Vega's Claude-powered cyber defense platform gave a top-four global bank access to telemetry that it previously could not afford, according to the Claude customer case study on Vega. The bank had lacked visibility into Amazon VPC Flow Logs, AWS CloudTrail and Microsoft 365 telemetry. Ingesting that data into a legacy security information and event management (SIEM) platform would have cost an additional $6 million.